**How does tres-invoice-bill-matching find the payment for a bill without loading the whole TRES ledger?**

This TRES Finance plugin skill has Claude query `transaction` with server-side filters. `platform` limits the network, for example `"ethereum"`. `timestamp_Gte` and `timestamp_Lte` apply the date window. `children_Asset_Identifier_In` restricts the asset, using the bill's `configuredAsset.identifier` (such as the USDC contract) or the invoice's expected asset. `children_FiatValue_Between` sets a fiat window around `origAmount`. Optionally, `children_BalanceFactor` fixes the direction: `-1` for an outflow paying a bill, `1` for an inflow paying an invoice. If the result set is still large after filtering, Claude is instructed to ask you for a tighter date or an amount refinement before presenting any candidates.